Rosa maintains report automation for a freight company. Each time her Python script triggers an agent job, she notes it in a spreadsheet so she can look up past executions later, and the sheet keeps drifting out of date.

The Anthropic Python SDK has a beta resource for reading those executions, called deployment runs, at `client.beta.deployment_runs`. It lists two methods. `retrieve(deployment_run_id)` sends GET /v1/deployment_runs/{deployment_run_id} and returns one `BetaManagedAgentsDeploymentRun`. `list(**params)` sends GET /v1/deployment_runs and returns `SyncPageCursor[BetaManagedAgentsDeploymentRun]`.

```python
runs = client.beta.deployment_runs.list(**params)
run = client.beta.deployment_runs.retrieve(deployment_run_id)
```

Here `client` is the SDK client. Both calls are GET requests. The call that triggers a run sits on a different beta resource: `client.beta.deployments.run(deployment_id)` also returns a `BetaManagedAgentsDeploymentRun`.